Request packing helps a Claude API job finish sooner by grouping several items into one request, where the task allows it. It suits work whose finish time is what matters. Packing is not neutral for the model, though, because a request holding many items reads differently from a request holding one. An eval should therefore check the quality of each individual item after the change.